**Entry, refresher, exit: letting an agent start multiagent workflows on its own**

Automatically launching multiagent workflows is expensive, so an application on the Claude Messages API may allow it only while a particular mode is active. The pattern has three parts: a grant of standing consent when the mode begins, a brief refresher repeated every several turns, and a notice once the mode is switched off. The consent is delivered by appending a `role: "system"` entry to `messages`, a mid-conversation system message, available on supported models including Claude Sonnet 5.6.